**Data residency on Claude Platform: two ways to set it**

Data residency is the set of Claude Platform controls that decide where data is processed and stored. Its per-request control is `inference_geo`, which selects where model inference runs: `"global"` lets inference run in any available geography, and `"us"` keeps it on US-based infrastructure. The feature works only on select models, and it is eligible for both zero data retention and HIPAA readiness.

How a developer applies the control depends on the product.

With the Messages API, there are two options. The developer can put `inference_geo` in each `POST /v1/messages` request, or can configure a default inference geo for the workspace so that individual calls need no such field.

With Claude Managed Agents, the setting belongs to the agent. The developer pins `inference_geo` in the agent's model configuration, and that pin determines the geography serving model requests for sessions that run the agent. A single session can use a different value through an override supplied when that session is created. When an agent's model configuration contains no pin at all, the agent follows the default inference geo of its workspace.

The workspace default therefore serves both products. It covers Messages API traffic when a team prefers one central setting, and it is the fallback for every unpinned Managed Agents agent. These descriptions apply to the Claude API; on Claude Models on Google Cloud (Anthropic managed), the workspace's inference geo settings cannot be configured.